"Within" or "outside" a stated reference is the only framing allowed for a drift, risk or concentration figure, and calling the figure good or bad is ruled out. The same limit covers the Executive Summary, notes and chat reply, which are to describe rather than characterize, although the Executive Summary must still identify what matters most. The reason is that the workflow setting these instructions for Claude takes no suitability position. That workflow is the portfolio-rebalance-review skill in Anthropic's Claude for Financial Advisors plugin.